The orchestrator skill in the Wix plugin for Claude coordinates development tasks, and it does three things. First, it automatically determines the right extension type for the use case. It then spawns implementation sub-agents, the helper agents that carry out the implementation. It also validates the result. The plugin's Claude marketplace listing calls it an "intelligent orchestrator skill."